**Decision guide: which Zoom surface fits the task?**

The Zoom plugin for Claude, a partner-built plugin in the anthropics/knowledge-work-plugins repository, helps developers choose among Zoom's surfaces. Its zoom-mcp skill gives enough guidance to sort a task into one of three routes. MCP here means Model Context Protocol, the standard over which Zoom's hosted tools are called.

**The task is to find, fetch or write up meeting material.** Zoom MCP is the match, provided the work falls within what the current surface is centered on: semantic meeting search, retrieval of meeting assets, retrieval of recording resources, and creation of Zoom Docs from Markdown. For finding meetings, the tool `search_meetings` does more than filter by title. It retrieves semantically over meeting content, assets linked to recaps and artifacts linked to recordings. Two families of results are useful: recap-oriented ones, which carry AI summaries and linked assets, and recording-oriented ones, which serve post-meeting content retrieval.

**The task needs deterministic meeting CRUD.** CRUD stands for create, read, update and delete. The skill sends such work to the plugin's REST API skill and warns against assuming that these operations exist on the current Zoom MCP surface.

**The task concerns whiteboards.** Zoom hosts a separate Whiteboard MCP server, and the plugin covers it in a dedicated whiteboard skill. The recommended connection is Streamable HTTP at `https://mcp-us.zoom.us/mcp/whiteboard/streamable`, with SSE available as a fallback at `https://mcp-us.zoom.us/mcp/whiteboard/sse`.